Anthropic's TypeScript, C#, PHP, and Ruby SDKs are official Claude API clients with traits specific to their ecosystems. The TypeScript SDK supports Node.js, Deno, Bun, and browsers. The C# SDK supports .NET Standard 2.0+ and offers `IChatClient` integration. Value objects and the builder pattern shape the PHP SDK, and the Ruby SDK comes with Sorbet types and streaming helpers.